# Timeline: The Owner's Role in Business-Pulse, from First Report to Week Four

The business-pulse skill in Anthropic's Small Business plugin produces a pulse, a report with red, yellow and green ratings driven by default cutoffs in its `thresholds.md` file. The file leaves certain judgments to the business owner, and they arise at different points.

**Before the first pulse.** No currency conversion is required. Amount thresholds are in the business's own currency, so a line set at "200" means 200 of whatever the business invoices in. These amounts mark where attention is due and are not legal lines.

**On the first pulse.** Any threshold marked `# TODO: confirm with owner` should produce a note at the top of the first output, so the owner knows to tune it. The 6-month cutoff for a green cash runway is marked this way, and the monthly revenue target used in pipeline coverage carries a similar comment, `# TODO: confirm target with owner`.

**Whenever a complaint appears.** The Watch List section works without numbers. Any escalation or complaint found in mail or Slack gets surfaced. The file's instruction reads: "Severity is contextual; surface and let the owner decide."

**After 4 weeks of use.** This is when the file advises revisiting the thresholds. It describes the defaults as conservative starting points and says that a healthy business will feel like it is always green under them. The suggested change is to tighten the cutoffs so that they reflect the points at which the owner actually wants to act.